**A teammate's Bash hook works for her in Claude Code, but it fails on my Windows PC. Doesn't Claude Code always run hooks in Bash?**

Not when Git Bash is unavailable. On Windows without it, a shell-form hook (a `command` that runs through a shell) with no `shell` field set runs in PowerShell, and a hook written for Bash can fail there. On `PreToolUse`, `PermissionRequest`, or `PreSkillShellCommand`, that failure can block the action.

You have two fixes, depending on your machine:

- If Git Bash isn't installed, install Git for Windows from https://git-scm.com/downloads/win.
- If it's installed somewhere Claude Code doesn't find it, set `CLAUDE_CODE_GIT_BASH_PATH`.

Start a new session after either change.